**Documentation Gap Check (Prior Authorization Review skill, Step 6)**

The Documentation Gap Check is Step 6 of Subskill 1, Intake & Assessment, in the Prior Authorization Review skill in the anthropics/healthcare GitHub repository. It compares the coverage policy's documentation requirements with the clinical data extracted from the request. Every required document that cannot be found becomes a gap with three fields: `what` names the required document, `critical` says whether it is critical, and `request` holds specific request text.

```python
gaps = []
for required_doc in policy_documentation_requirements:
    if not found_in_clinical_data(required_doc):
        gaps.append({
            "what": required_doc,
            "critical": determine_if_critical(required_doc),
            "request": specific_request_text(required_doc)
        })
```